Permissions, audio route and camera availability are the items behind a device/media state mismatch in an Android app using the Zoom Meeting SDK. A meeting number, passcode or meeting type that does not match belongs instead under join/start parameter mismatch. That is how the Android Lifecycle Workflow classifies these problems in its list of four failure domains. The guide ships in the partner-built Zoom plugin for Claude, in the GitHub repository anthropics/knowledge-work-plugins.